Vital Care Finder, the doctor-search plugin in the Claude marketplace, works from a short set of inputs. The user describes the type of doctor wanted or the medical issue at hand, then gives a location as either a ZIP code or a city and state. A third input is optional: naming an insurance carrier or a specific plan filters the results. A search can run without any insurance information at all.